**What exactly breaks if a Claude conversation starts under one user profile ID and continues under another?**

The risk arises when one side of the switch is a `passthrough` ID, meaning a user profile whose `access_type` is `passthrough`, such as one for a company that buys API access from you. A switch between that ID and any other ID, or no ID, in either direction, has three effects on the Claude API:

* The API can drop earlier thinking blocks, and Claude then answers without that reasoning.
* Token counts can leave those blocks out.
* A request to continue a message thread returns `404`.

Avoid the switch by sending the same `passthrough` ID on every request in the conversation, token counting requests included.